**How long after a Claude Managed Agents session goes idle do its output files become listable? I thought it was instant.**

Not quite. There is a brief indexing lag of roughly 1 to 3 seconds between the `session.status_idle` event and output files appearing in `files.list`. An empty result in that window can simply mean the files are not indexed yet, and retrying once or twice handles it. In the Python SDK (beta):

```python
import time

for attempt in range(3):
    files = client.beta.files.list(
        scope_id=session.id,
        betas=["managed-agents-2026-04-01"],
    )
    if files.data:
        break
    time.sleep(2)
```

This makes one call plus up to two retries, and the two-second pause is just an example value. The output files in question are those the agent wrote to `/mnt/session/outputs/`.